Sixteen weeks of marathon training produce a very long chat. The developer of a running-coach app built on the Claude API has a ticket on the board that reads "write something to boil down old messages," and expects to spend days on a prompt and the code around it.

Compaction in the Claude API removes that summarization work. It replaces the older turns of a conversation with a summary, and Claude writes that summary on the server. The app needs no summarization code of its own.

Two kinds exist, both in beta. With compaction on demand, the app sends a request for the summary and swaps the result into the history. With compaction at a token threshold, the API compacts when input tokens reach a trigger that the developer sets. Anthropic recommends the on-demand kind wherever it is available.